**MRTR is mandatory for server-to-client requests**

The Multi Round-Trip Requests (MRTR) pattern is the required channel for server-to-client requests in the Model Context Protocol (MCP) 2026-07-28 specification. Servers MUST use it for requests such as `roots/list`, `sampling/createMessage` or `elicitation/create`. With MRTR, the server places what it needs inside its response to a client request, and the client supplies the answers on a retry. Sending those methods as independent server-initiated requests is no longer supported.